**Why Claude Code contacts `oauth2.googleapis.com` under console settings**

Traffic from a developer's terminal to Google at `oauth2.googleapis.com` carries three kinds of data when Claude Code uses the organization's Enterprise Admin Console connection: an authorization code, tokens, and the organization's **Google OAuth client secret**. The code and the tokens belong to the developer's Google sign-in. The feature that produces this traffic is in-app Google sign-in, and the exchange comes in addition to what Claude Code trades with Anthropic for the organization sign-in and the settings.